**Decision guide: financial disclosure in Anthropic's clinical-trial-protocol skill**

The conflict of interest (COI) policy that Anthropic's clinical-trial-protocol skill (anthropics/healthcare repository) writes into a preliminary protocol follows 21 CFR Part 54, Financial Disclosure by Clinical Investigators. The generated text is not legal or regulatory advice.

**Step 1: Does the person disclose?** All investigators and sub-investigators disclose their financial interests.

**Step 2: Is the interest disclosable?** The skill lists four kinds, and a yes to any of these questions identifies one.
1. Is any payment in the investigator's compensation tied to the study outcome?
2. Does the investigator have a proprietary interest in the product, such as a patent, trademark, copyright or licensing?
3. Does the investigator hold equity in the sponsor exceeding $50,000?
4. Does the investigator receive significant payments of other sorts exceeding $25,000 annually for services not directly related to the study?

**Step 3: When and where is it filed?** The form is completed annually and at study completion, then submitted to the sponsor. The sponsor maintains the disclosure records and sends them to FDA with the marketing application.

**Step 4: Could the conflict affect the data?** The sponsor reviews the disclosures. If it identifies a potential COI, it assesses whether that conflict could affect data integrity.

**Step 5: Which mitigation fits?** The listed strategies are increased monitoring, independent data verification, excluding the investigator from the study, and disclosing the COI to the institutional review board (IRB) and in publications. The IRB may review and approve, or it may require additional mitigation.